Going from a prompt written in natural language to a merged pull request, autonomously and in the background, is the job Spotify gave its coding agent. The company wanted to automate sophisticated code changes that traditional scripting couldn't handle. In July 2025 it did so by taking Fleet Management, its system for multi-repository changes, and integrating the Claude Agent SDK into that infrastructure, as Anthropic's customer case study on Spotify recounts.